**Who adds the required beta header?**

A raw HTTP call to a beta Claude API endpoint such as `/v1/agents`, `/v1/tunnels` or `/v1/memory_stores` needs its required `anthropic-beta` value written in by the developer. A tunnels request, for example, carries `anthropic-beta: mcp-tunnels-2026-06-22`. SDK users skip that step, because the right header for each of these endpoints is attached for them when they call through the SDK's beta namespace, `client.beta`.